`AADSTS900144` is the error Entra shows during Claude Desktop bootstrap sign-in when `bootstrapOidc.scopes` is empty; an identity provider may instead report `invalid_request: scope`. Bootstrap sign-in is the browser sign-in whose token Claude Desktop sends to the organization's bootstrap server, the HTTPS endpoint that returns the user's configuration. An empty `scopes` is the likely cause of either message, because the field is required. Fill it with space-separated scopes that yield a token whose audience matches what the bootstrap server validates.